**Recipe: promote a prompt only after it has earned it (Managed Agents, Python SDK)**

A session in Claude Managed Agents is a stateful run of an agent, and it can name the exact agent version to use. That lets production stay on a proven configuration while the agent keeps changing.

1. **Record the proven version.** Responses from `agents.create()` and `agents.update()` carry a `version` field. Save it beside the `agent_id`. If nothing was saved, `GET /v1/agents/{id}` reports the current latest in `.version`.

2. **Pin production traffic.**

```python
session = client.beta.sessions.create(
    agent={"type": "agent", "id": agent_id, "version": proven_version},
    environment_id=environment_id,
)
```

3. **Edit the agent.** Each `POST /v1/agents/{id}` that alters something adds the next integer to a sequence that began at 1. A request that alters nothing hands back the current version. Past versions are immutable and history only grows, so the proven version cannot be disturbed.

4. **Trial the latest.** The string form, or an object without `version`, resolves to whichever version is newest at the moment the session is created:

```python
trial = client.beta.sessions.create(
    agent=agent_id,
    environment_id=environment_id,
)
```

5. **Promote or retreat.** When trials look good, set `proven_version` to the new number. Sessions already running on the old version are not broken by any of these updates. If the new system prompt regresses after promotion, set `proven_version` back to the earlier number, so that new sessions start on the prior configuration while you debug.